**Q: I've got my Zoom RTMS webhook payload and it has `server_urls` in it. Do I point both WebSockets at that?**

No, only the first one. RTMS uses a signaling WebSocket for control and a media WebSocket for data, and their addresses come from different places, according to the Zoom plugin's RTMS reference in anthropics/knowledge-work-plugins. The `server_urls` value in the webhook payload is the address for the signaling WebSocket. The media WebSocket's address arrives later: complete the signaling handshake, then read `media_server.server_urls.all` from the signaling server's handshake response and connect the media socket to that URL.